**How did Claude get into Asana's data model?**

Asana did the integration through collaboration in Anthropic's Early Access Programs. As Anthropic's customer story on Asana reports, the company integrated Claude into its proprietary Work Graph® data model by that route. The Work Graph is Asana's model of work-related relationships, context and information across an entire organization. The story says that by combining Claude's capabilities with the Work Graph's understanding of organizational relationships and processes, Asana creates an intuitive platform that enhances team collaboration.